Enterprise customers looking for tools powered by Claude have a dedicated place to find them: the Claude Marketplace. Its listings are Claude-powered solutions from companies that are themselves Anthropic customers. Organizations with an existing Anthropic commitment can put some of it toward these tools by talking to their Anthropic account team.